The `AnthropicReadOnlyAccess`, `AnthropicInferenceAccess`, and `AnthropicLimitedAccess` managed policies on Claude Platform on AWS allow more than a look at memory store metadata. Their `Get*` wildcards also cover reading every memory in a store and the memory version history. The routes involved are `GET` on `/v1/memory_stores/{id}` and on its `/memories`, `/memories/{id}`, `/memory_versions`, and `/memory_versions/{id}` paths. One AWS IAM action stands behind all five reads: `aws-external-anthropic:GetMemoryStore`.